An agency that builds support bots for retailers writes a nightly inventory of its client environments. The developer asks for 10 entries as a quick test and is puzzled when the loop prints many more.

This is how listing workspaces behaves in the Anthropic Python SDK. Workspaces are the units that separate projects within a Claude Platform organization, and the Admin API lists them:

```python
import anthropic

client = anthropic.Anthropic()  # Admin API key in ANTHROPIC_API_KEY

workspaces = client.organization.workspaces.list(limit=10, include_archived=False)

for workspace in workspaces:
    print(f"{workspace.id}: {workspace.name}")
```

As the loop runs, the SDK fetches further pages automatically. So `limit=10` sets how many workspaces come in each page and does not cap the total. For the nightly inventory this means no hand-written pagination is needed. For the quick test, the developer has to stop the loop after 10 items.